**Am I charged when Claude's response is refused partway through a stream?**

The user never got a full answer and we threw away the partial text, so I'd expect the request to be free. Is it?

**Answer:** It is billed. When a safety classifier stops a Claude response partway through a stream, you pay for the input tokens and for the output produced so far. Discarding the text in your app doesn't change that. In the Messages API, the `message_delta` event that carries `stop_reason` `"refusal"` also shows usage. A refused stream might report `"usage":{"output_tokens":18}`, for example. This rule describes a refusal that arrives mid-stream, after some output was generated.